# Questions about Claude Tag Federated agent access

**Whose identity does Claude use when it calls our systems from Slack?**
In Slack channels, Claude Tag acts under its own agent identity, not as a person. Federated agent access lets that identity prove itself with a short-lived, signed identity token, which takes the place of a credential stored in Claude.

**Can our services use it to authenticate to the Claude API?**
No. Federated agent access covers only Claude proving who it is to your systems. Workloads that need to prove their identity to the Claude API use Workload Identity Federation on the Claude Developer Platform.

**Who does what during setup?**
In the console, an admin connects a gateway, AWS role, Google Cloud identity or authorization server under **Federated agent access**, adds it to a bundle, and applies it to the channels where Claude should use it. On your side, the cloud or gateway administrator makes the system trust Anthropic's issuer and has it check that each token's subject belongs to your organization.

**We run on Google Cloud. Which option fits?**
Choose **Google Cloud identity** when Claude should call Google Cloud APIs under an identity that you govern with IAM. Google Cloud accepts the token through a workload identity pool and issues an access token for the federated identity.

**Do we have to name a Google Cloud service account?**
Naming one is optional. If you do, the federated identity acts as that service account.

**Does it work in direct messages?**
It does not work in one-to-one direct messages from members who have connected a Claude account. Those run under the individual's own account and not under the organization's agent identity.